**Reading a Slack channel's Claude Tag configuration after an update**

The values `{"type": "allow"}` and `{"type": "automatic"}` show up in the example reply to a Claude Tag channel update, the first as `guest_policy` and the second as `reply_mode`. Next to them sit the boolean `enabled` and the string values `environment_id`, `instructions` and `model`. All six are grouped under the `settings` key of the response from the Claude API's beta Update Slack Channel endpoint, `POST /v1/organizations/claude_tag/slack_channels/{id}`.